**Q: What does `organization_not_eligible` mean in the Claude API, and who do I talk to about it?**

In the beta Organization API, `organization_not_eligible` is an HTTP 400 error meaning that the feature you tried to use isn't offered to your organization.

The error's `message` takes one of two forms. It may name the kind of organization. When it names none, it tells you to contact your Anthropic account team. Read the `message` first to see which case applies. To detect the error in code, check the details object, `BetaOrganizationNotEligibleErrorDetails`, which carries `error_code: "organization_not_eligible"`.